# Worked example: a Claude Tag Bundle near the 200-entry limit

An administrator maintains a Claude Tag Bundle that holds 199 distinct Plugins. Changes go through the Claude API's beta Update Bundle Plugins method, `POST /v1/organizations/claude_tag/bundles/{bundle_id}/plugins`, which replaces the Plugins a Bundle holds with the entries sent in `plugin_ids`. Each case below starts from the same 199 entries.

**Case A: 199 existing entries plus one new Plugin.** The list has 200 distinct entries. An update that adds an entry may hold at most 200, so this one is within the limit. The new entry must still be an identifier that starts with `plugin_` and names a Plugin available to the organization.

**Case B: 199 existing entries plus two new Plugins.** The list would reach 201 distinct entries while adding to the Bundle. The endpoint returns HTTP 400 with the code `plugin_limit_exceeded`.

**Case C: 198 existing entries plus two new Plugins.** Dropping one entry in the same request brings the total to 200, which fits. The omitted Plugin leaves the Bundle because the array replaces the old list.

**Case D: 199 existing entries plus one Plugin the organization cannot use.** The count of 200 is acceptable, but the added Plugin is not available to the organization. The result is HTTP 400 with `plugin_not_available`.

**Case E: the same 199 entries, one of which is no longer available to the organization.** Nothing is added here. The availability rule covers Plugins that an update adds, and a Plugin the Bundle already holds can always be kept by sending its entry back as it is.